During a year-end tidy-up at an advertising agency, Kwame's script takes service accounts out of a dozen client workspaces. Most calls come back 200, but three come back 400, and all three point at workspaces that the agency archived when those campaigns ended.

The archived state explains the failures. The Claude API's Remove Workspace From Service Account endpoint (`DELETE /v1/organizations/service_accounts/{service_account_id}/workspaces/{workspace_id}`) returns HTTP 400 when the target workspace is archived.

Kwame should not read this as a complaint about a membership that is already gone. Removal is idempotent, so a repeated delete of a removed membership returns 200. To keep his run clean, he can leave the archived workspaces' IDs off the list that his script processes, or have the script record a 400 on those workspaces separately from other errors.